Under async tools, a beta feature of Claude Managed Agents on select models, the agent follows a simple cycle while its scripts run. Scripts are the short programs it writes to call tools. The agent waits until a message arrives, a script gives output, or a script ends. At that point it chooses among three moves: respond, start more scripts, or return to waiting.